**Pre-mortem: how an unapproved customer could end up with ZDR**

*Setting.* A vendor on the Claude API is preparing for its end customers to apply to Anthropic for zero data retention (ZDR) on Covered Models. The team imagines failures before any happen.

*Failure 1: the admin accepts early.* All production requests still go through the Default Workspace, which lacks 30-day retention. The admin accepts the **Platform Zero Data Retention terms** in the Verification Portal. Acceptance switches on ZDR access to the covered models in each workspace that doesn't have 30-day retention, and the Default Workspace is among them. Customers that Anthropic never approved now get ZDR. Prevention: create and test two workspaces first, one with ZDR for approved end customers and one with 30-day retention for everyone else.

*Failure 2: the later-date exception is stretched.* Anthropic gave the vendor a later date for one model, and the team assumes that all separation can wait. Accepting before separating is allowed only when the vendor uses nothing but a model with a later date. Any other model under the terms needs its traffic separated before acceptance.

*Failure 3: traffic moves once access is on.* An engineer confirms access and reroutes an applicant at once. Until Anthropic approves that end customer, all of its requests to covered models belong in the 30-day workspace, and the move comes only after the approval check.

*Failure 4: the wrong terms.* The admin accepted the Enterprise Frontier Safeguards terms and considers the job done. Those terms don't replace the Platform terms. If the Platform terms don't show in the portal, the team asks its account team.